# Decision Guide: Reviewing the Authorization Logic of a Zoom Integration

The Zoom plugin for Claude, a partner-built plugin in Anthropic's knowledge-work-plugins GitHub repository, ships a reference called `authorization-patterns.md`. It lists six best practices for the authorization code a developer writes in their own Zoom integration backend: validate upfront, fail fast, graceful degradation, audit logging, principle of least privilege, and token caching. These are patterns for the developer's application, not a description of how Zoom authorizes requests internally. The questions below apply three of them to design decisions.

**Which scopes should the integration request?** A scope is an OAuth permission such as `meeting:read`. Under the principle of least privilege, the reference says to request only the scopes the integration needs. An integration that never fetches recordings would therefore leave `recording:read` out of its request.

**Should a missing permission stop a chain of Zoom API calls?** The answer depends on whether the step is required or optional. For an optional step, the reference recommends graceful degradation: skip that step and let the rest of the chain continue rather than failing it entirely. In the reference's sample code, a required step that lacks its scopes throws an error and ends the chain.

**Which authorization decisions belong in the log?** All of them, according to the reference's audit logging practice. Its decision flow has several outcomes: a 401 when no token is present or the token is invalid, a 403 when scopes are insufficient or the user lacks access to the resource, and execution of the operation when every check passes. Logging all decisions covers both the denials and the approvals.